**Q: Surely we can reuse the workspace that has EFS on for our engineers' own prompt experiments? It's already configured, and it would save making another one.**

No, keep that work out of it. For a platform that offers Enterprise Frontier Safeguards (EFS) to its customers, a request of the platform's own is one of the causes of the 400 approval errors, such as `storage_not_approved`, in a workspace with EFS on. The fix is to stop sending your own requests through that workspace.

When the refused request belongs to a customer instead, look at a different cause: check that the request carries an approved user profile ID. A request without one can be refused with the same kind of 400 error.